While labeling workspaces in an internal inventory, a developer at a meeting-notes startup marks one as "nothing kept by Anthropic" because its stored data is encrypted. The workspace uses Anthropic-managed storage, so the label is wrong.

On Anthropic-managed storage, Anthropic stores encrypted copies of the workspace's prompts and responses. The copies are encrypted, but they exist and Anthropic holds them. For that reason such a workspace isn't on Enterprise Frontier Safeguards (EFS), the beta offering that gives eligible organizations Zero Data Retention with Claude's most capable models. Under EFS, Anthropic doesn't retain prompts and responses, and Sealed Safety Data is written to storage that the customer owns. The developer corrects the entry to say that the workspace is on Anthropic-managed storage and isn't on EFS.